**What goes in `custom_tool_use_id`? The tool's name?**

*I'm new to Claude Managed Agents and using the Python SDK. I was about to set `custom_tool_use_id` to `"run_tests"` and `content` to my output string. Is that right?*

Both values need changing. The `custom_tool_use_id` field of a `user.custom_tool_result` event identifies one specific call, so it takes the `id` of the `agent.custom_tool_use` event in which the agent requested the tool. That is `event.id` in your loop, a value that looks like `sevt_abc123`. The `content` field is a list of content blocks, so wrap your string in a text block:

```python
result = {
    "type": "user.custom_tool_result",
    "custom_tool_use_id": event.id,  # e.g. "sevt_abc123"
    "content": [{"type": "text", "text": "All 42 tests passed."}],
}
client.beta.sessions.events.send(session_id=session.id, events=[result])
```

The tool's name arrives separately, as `event.name`.